**Q: I'm new to this. What can the Claude Security plugin for Claude Code do if I put it in GitHub Actions?**

The plugin, which lives in the anthropics/claude-plugins-official repository, runs as a GitHub Action that scans code for security vulnerabilities in two ways, and a repository can use either or both.

A pull request review is for catching flaws before they merge. It scans the changes in each pull request, posts a review, and later posts its suggested fixes.

A scheduled scan is for finding flaws in code that already exists. It covers the whole repository instead of one set of changes, and its result is a report in the job summary rather than a review on a pull request.